**Q: I'm wiring a GitHub MCP server into my Claude Managed Agents agent in Java, and I can't find where the token goes on `addMcpServer`. Am I missing a field?**

No field is missing, because the agent definition carries no auth. In Claude Managed Agents (beta, under `client.beta()`), the agent declares the MCP server by name and URL only. Credentials live in a vault, a separate object that stores them for MCP server URLs, and each session attaches the vaults it needs with `addVaultId`.

```java
// On AgentCreateParams.builder(): name and URL, no auth
.addMcpServer(BetaManagedAgentsUrlMcpServerParams.builder()
    .name("github")
    .url("https://api.githubcopilot.com/mcp/")
    .build())

// The session brings the credentials
var session = client.beta().sessions().create(SessionCreateParams.builder()
    .agent(agent.id())
    .environmentId(environment.id())
    .asyncTools(BetaManagedAgentsSessionAsyncToolsEnabledParams.builder().build())
    .addVaultId(vault.id())
    .build());
```

Here `vault` is one you created earlier, holding a credential for that server's URL.